**Family groups and the Claude mobile app age restriction**

*Question:* I'm 19, but my phone account has been in my parents' family setup since I was a kid. Could that be why the Claude app says I don't meet the minimum age?

*Answer:* It could be. If your Google account or Apple Account belongs to a family group, such as Google Family Link or Apple Family Sharing, a parent or guardian may have set your age when the account was created. The Claude mobile app shows its restriction when the Play Store or App Store identifies you as under 18 from your account information. You may need to work with your parent or guardian to review or update it, since Anthropic cannot access or change app store account information.